An investment committee meets tomorrow morning, and a managing director asks her associate what review the acquisition workbook gets before anyone hands it over. The associate builds it with Claude and the datapack-builder skill, which comes with the investment-banking plugin in Anthropic's financial-services GitHub repository and produces data packs, meaning standardized Excel workbooks of a company's financial data.

The skill tells Claude to complete a final delivery checklist before delivering a data pack. That checklist has seven parts:

1. Structure
2. Data accuracy
3. Formatting of years and numbers
4. Professional formatting standards
5. Content completeness
6. Documentation
7. Final output

The associate can tell the director that the required review reaches from the order of the tabs and the balance sheet check to source citations and the filename, and that the skill places it ahead of delivery.